**The `sonnet` alias before Claude Code v2.1.332**

The `sonnet` alias resolves to Sonnet 4.5 on Google Cloud's Agent Platform and Microsoft Foundry in Claude Code versions before v2.1.332, and so does the default model on Microsoft Foundry. Sonnet 4.5 has retired on both platforms. Set `ANTHROPIC_DEFAULT_SONNET_MODEL` to a newer model such as `claude-sonnet-5`, or on Foundry to the newer model's deployment name. Set `ANTHROPIC_DEFAULT_OPUS_MODEL` as well, because otherwise the default model on Agent Platform can become the Sonnet model you set.

```bash
# Google Cloud's Agent Platform
export ANTHROPIC_DEFAULT_SONNET_MODEL='claude-sonnet-5'
export ANTHROPIC_DEFAULT_OPUS_MODEL='claude-opus-4-8'
```